**How to start using Project tags as a Claude Enterprise Owner**

Project tags is a feature for eligible Claude Enterprise organizations. It lets people label projects, chats, and sessions in Claude with a code that the organization already has in use. These steps are for an Owner of such an organization.

1. **Pick the code.** Start from an identifier that already exists in your organization. A charge code or a client-matter number is the kind of code that Anthropic names for this purpose.

2. **Note who will see it.** Tag names and tag values can be seen by everyone in your organization, so they are not limited to Owners or to the person who applied the tag.

3. **Go to the Tags page.** Open Organization settings > Organization > Tags. Project tags is already on automatically if your organization is eligible, so you do not need to enable the feature first.

4. **Select Create tag.** This is the action that puts the feature to use. Until an Owner selects Create tag, nothing changes for the organization, even though Project tags is on.

5. **Decide about work outside projects.** Some chats and sessions do not belong to a project. As an Owner, you can also let people tag those chats and sessions.

Steps 4 and 5 are both Owner actions: creating a tag is what starts things, and allowing tags outside projects is a further option.